**Q: Our storage cleanup job sweeps old logs every week. Do Managed Agents transcripts age out by themselves, or should the job handle those too?**

Plan for your job to handle them. In Claude Managed Agents (beta), a session is a stateful resource, meaning the platform holds on to what happened in it, and its transcript persists until you delete it. Removal is an action on your side. This goes together with the product's data-handling status: Managed Agents is not eligible for zero data retention (ZDR). The single exception is self-hosted Managed Agents under Legacy ZDR. If your agent runs in a `type: cloud` environment, that exception doesn't reach you, and each session's transcript stays stored until you remove it.